A quality assurance manager suspects that AI only saves time for people typing out new features, and that testers and technical writers gain little. The 2026 State of AI Agents Report points the other way. In the survey behind it, conducted by Anthropic and the research firm Material among over 500 technical leaders, organizations reported time savings across the entire development lifecycle. The figures were 58% for planning and ideation, 59% for code generation, 59% for documentation, and 59% for code review and testing. Review and testing, the manager's own area, matched code generation exactly, and planning trailed by a single point. Anthropic reported these results on December 9, 2025.